Two sisters run a bakery. One wants the weekly numbers to appear automatically somewhere both of them can look, and the other points out that most of their figures live in a spreadsheet.

The `/monday-brief` workflow in Claude for Small Business handles both concerns. It produces a one-page summary of cash, sales, pipeline and overdue invoices. If it is set to "weekly" during setup, it runs at the same time every Monday, and there is an option to push the brief to a standing dashboard via an artifact or website. For the second sister's point, an owner can upload a spreadsheet, and Claude builds the brief and the reports from whatever is shared.